**`always_allow` on custom tools in Claude Managed Agents**

`always_allow` is the value that Claude Managed Agents API responses show on custom tools that have no permission policy. It began appearing on December 9, 2026, when custom tools gained permission policies such as `auto` (the server checks each call) and `always_ask` (you approve each call). Because responses now include this value, update the `ant` CLI before you next run `ant apply`.